**Variant B of my Claude prompt came in a hair cheaper than the current one, and variant C did too, but both gaps are smaller than the wobble between repeat runs. Try a D?**

No, you have hit the stopping rule. In an eval-driven cost-reduction search for a Claude app, prompt rounds end when two consecutive variants fail to beat the incumbent, your current best prompt, beyond the noise band. That wobble between repeat runs is the noise band, so a gap inside it doesn't count as a win. B and C are your two consecutive misses, and the incumbent stays.

A second limit applies even when variants keep edging ahead: cap prompt work at about 3-4 rounds per model.